OpenAI Ads Optimizer, the Claude marketplace plugin by Automations.app, bundles 19 skills for OpenAI ChatGPT Ads. Between them they address eight areas: campaign planning, context hints, creative, budgets, conversion measurement, reporting, feeds and policy review. The skills are described as independent and educational, with no affiliation to or endorsement from OpenAI.